**Q: I found and fixed a bug in my MCP server using the MCP Inspector's web UI. How do I make my build pipeline catch it if it comes back?**

Turn the finding into a CI assertion with the MCP Inspector's CLI. Run it with `--format json` and `--stored-auth-only`, and pipe the output to `jq -e`, which carries your assertion.

```bash
mcp-inspector --cli <target> --method tools/list --format json --stored-auth-only \
  | jq -e '<your assertion>'
```

`<target>` is either a positional stdio command or `--server-url <url> --transport http`, and `<your assertion>` is a `jq` filter that expresses what you found. `tools/list` is only an example method. The `--stored-auth-only` flag makes a missing token fail fast instead of starting interactive OAuth. This is the last step of the Inspector's recommended development loop.